In some Projects and cloud Cowork sessions, Claude can put suggested skills (reusable prompt-based workflows) in front of you on a card. The card lets you look them over and save them to your claude.ai account. The Claude Code built-in tool that displays it is `propose_skills`, a name written in lowercase with an underscore.